Chapter 03 of Anthropic's guide "Scaling agentic coding across your organization" is titled "Rolling out agentic coding at your organization." It states that the most successful agentic coding rollouts follow a deliberate expansion strategy that builds expertise and enthusiasm organically. The chapter lays out that strategy in three steps, drawn from what Anthropic says it has seen work: start with power users, launch with a hackathon, and scale through internal expertise.